**Release date and knowledge date aren't the same**

A genomics news digest, built by an organization that Anthropic has verified, carries a footer saying that its assistant is "current through June 2026." The developer took that date from the launch of Claude Mythos 5, and readers now ask about spring 2026 studies expecting informed answers.

The footer is about five months off. Claude Mythos 5 was released on June 9, 2026, but its reliable knowledge cutoff and its training data cutoff are both January 2026. The reliable knowledge cutoff is the date through which a model's knowledge is most extensive and reliable. The footer should say January 2026. For later studies, the digest can place the article text in the prompt, where the 1M-token context window of Claude Mythos 5 leaves ample room.